**Where to put a workflow that should run only sometimes**

Some Claude Code workflows should be ready when needed without affecting each prompt. Placing one in CLAUDE.md would not achieve that, since that file is loaded all the time and influences every interaction. What suits the case is something that enters the conversation only on demand: when a user calls it directly, or when Claude finds that the task matches its description field. In Claude Code, that on-demand container is a skill.